**Q: When a user exits a Zoom Video SDK session in my Windows app, I just leave the session and keep my event listeners attached for next time. That's fine, isn't it?**

Not according to the partner-built Zoom plugin in anthropics/knowledge-work-plugins. Its Video SDK Windows preflight runbook says to remove listeners, because leaving them attached can produce duplicate callbacks on rejoin. The cleanup and upgrade step has three items in total: leave or end the session and release helper/client resources, remove listeners to avoid duplicate callbacks on rejoin, and re-check SDK version compatibility before deployment updates. Leaving the session covers only part of the first item.